**Settings that are fixed once the sandboxed command runs**

Some sandbox settings are consumed once and not read again. Filesystem rules go into the macOS seatbelt profile, the Linux bubblewrap argv or the Windows ACEs; credential masks are built at the time the command is wrapped; and the proxy servers take `network.parentProxy` and the choice of whether to terminate TLS at all when they start. A config update sent after the command is running therefore leaves all of these as they were. This is the limit of `--control-fd`, the live config channel of the Anthropic Sandbox Runtime (`srt`).